Before a freelance bookkeeper installs anything new, she likes to know exactly what comes with it and which outside address it talks to. She is considering the Whenever plugin from the Claude marketplace, which is meant for building and managing Whenever workflow automations from Claude, and she wants a short inventory first.

The listing's "What's included" part gives a short answer. The Whenever plugin contains a single item, a connector, and that connector is also named Whenever. The listing states that it connects to mcp.whenever.dev. So her inventory has one entry: the Whenever connector, pointing at mcp.whenever.dev. Once she has noted that, she can use the "Add to Claude" button on the plugin's page, which opens in a new tab.